# Lecture notes: loud failures and quiet failures with thinking off

Problems with turning off thinking on the Claude API come in two kinds, and they are detected in different places.

**Loud failures** stop the request. They are 400 `invalid_request_error` responses, and two phrases in their messages need translation:

- "Thinking is disabled" describes a request that sends either of the two off values, `"disabled"` or `"between_tools"`. A Claude Sonnet 5.5 request with `"between_tools"` therefore counts as disabled in an error's wording.
- "Enable thinking" refers to adaptive thinking. A request follows that advice by dropping the `thinking` field or by sending this:

```json
{"thinking": {"type": "adaptive"}}
```

**Quiet failures** sit inside a response that came back normally, so they show up only in the output.

1. Claude Opus 5 with thinking off can write out a tool call as ordinary text. No tool runs for that text, and it remains in the conversation history on later turns.
2. Claude Opus 5 with thinking off can also let `<thinking>` and other internal tags into the text of its reply.
3. Claude Haiku 5.5 with thinking off can skip a tool call that it needs when the request combines JSON output with the developer's own tools.

Adaptive thinking is the first remedy for all three quiet failures. For the two Claude Opus 5 cases, pair it with a lower effort level, which a request sets through `output_config.effort`. For the Claude Haiku 5.5 case, the rule is to use adaptive thinking on requests that have both JSON output and your own tools.